**Q: Plain HTTP for our identity issuer and secret manager: still allowed in self-hosted Claude Managed Agents 0.20.0?**

No. Release 0.20.0 fails to start if an `issuer_url` begins with `http://`, and the same is true of a secret manager address that begins with `http://`. If you're coming from 0.17.0 or earlier, handle both as part of your upgrade changes.

Move the issuer to HTTPS. For the secret manager, switch the address to `https://` everywhere it's set. That includes variables such as `AWS_ENDPOINT_URL`, so review those along with your main settings.